**For a chart of how long each Claude Managed Agents session was busy, which number avoids double counting when threads work in parallel?**

Use `usage.active_seconds`. It measures the time during which at least one thread of the session was running, and a stretch in which several threads overlap counts only once.

The similarly named `stats.active_seconds`, in the session's timing statistics, is calculated differently: it sums the time of every thread separately. Suppose two threads run side by side for the same 30 seconds. That period adds 30 to `usage.active_seconds` and 60 to `stats.active_seconds`.

Chart the `usage` field for elapsed busy time, and choose the `stats` field only when you want the total of per-thread time.